`betas` is the field that switches on a particular beta feature when you create a message with the Anthropic Python SDK. It takes a list, and you add the beta header that belongs to the feature you want. The call goes through the client's `beta` property, which is the route to most beta API features. The example uses the header for context editing.

```python
from anthropic import Anthropic

client = Anthropic()

response = client.beta.messages.create(
    model="claude-opus-5-6",
    max_tokens=1024,
    messages=[{"role": "user", "content": "Hello, Claude"}],
    betas=["context-management-2025-06-27"],
)
```